A litigation support specialist at an insurer writes nearly the same notice again and again, telling colleagues to preserve documents for a lawsuit. She would like a standard reply generated for her, but she worries about the odd case where boilerplate is the wrong answer.

The Legal plugin for Claude handles repeat inquiries with:

```
/respond
```

This command creates templated responses for common inquiries such as data subject requests and discovery holds, the second being the kind of preservation notice she keeps drafting. Her worry is addressed by the plugin's legal-response skill, which generates a response from configured templates and has built-in escalation checks for situations that shouldn't use a templated reply.

The templates are configured, so the wording can follow her organization's own standards. Each draft still needs a lawyer's eye, since licensed attorneys should review all of the plugin's outputs.